The SuperBooks connector lets Claude pull financial reports from a user's account in SuperBooks, the bookkeeping software for freelancers and small teams. The reports available to Claude include profit & loss, burn rate, runway, spending, revenue, balances, top customers and recurring expenses, all drawn from the user's own books.